**Policy for new workspaces**, the organization-wide policy for Enterprise Frontier Safeguards (EFS, in beta) on Claude Platform, can set several kinds of requirement. Under **Who reviews flagged cases?**, it can require Anthropic Human Review to be on or to be off. It can require customer-owned storage, meaning your own bucket, or a customer-managed key, meaning an encryption key from your own key management service. It can also name one specific bucket or key.